**Starting a token-protected MCP server in a .NET shop**

Priya's team writes everything in C#. She has an internal tool server that AI clients reach over HTTP, and she wants only signed-in users to call it. Her first idea was to parse the `Authorization` header herself.

The better fit is the Model Context Protocol (MCP) C# SDK combined with ASP.NET Core's JWT bearer authentication on .NET 10. ASP.NET Core validates the OAuth access tokens, and the SDK hosts the MCP endpoint. A web project with two package references brings in both:

```xml
<Project Sdk="Microsoft.NET.Sdk.Web">

  <PropertyGroup>
    <TargetFramework>net10.0</TargetFramework>
    <Nullable>enable</Nullable>
    <ImplicitUsings>enable</ImplicitUsings>
  </PropertyGroup>

  <ItemGroup>
    <PackageReference Include="Microsoft.AspNetCore.Authentication.JwtBearer" Version="10.0.14" />
    <PackageReference Include="ModelContextProtocol.AspNetCore" Version="2.4.0" />
  </ItemGroup>

</Project>
```

Priya saves this as `ProtectedMcpServer.csproj`, puts the server code in `Program.cs`, and starts it with `dotnet run`.